Default effort is the value the effort parameter takes on the Claude API when a request does not set it. Claude Mythos 5.2 (verified organizations only) and Claude Fable 5.2 default to `high`. Claude Opus 5.6, Claude Sonnet 5.6 and Claude Haiku 5.5 default to `medium`. When a Claude model has no default effort value listed, the model does not support the effort parameter at all.